# Pairing session: giving an agent access to an MCP server through Terraform

Priya and Tom are adding an `anthropic_beta_vault_credential` with the Anthropic Terraform provider, which is in beta, so that a Managed Agents agent can call an MCP server.

**Tom:** How does the agent know that this credential belongs to its server? I don't see a reference between them.

**Priya:** The API pairs them by URL and by nothing else. Whatever URL the agent's `mcp_servers` entry uses, the credential's `mcp_server_url` has to be that same URL.

**Tom:** I have a static token for the service that is valid for a long time. Should I use it?

**Priya:** Check first whether the service supports OAuth. If it does, an `mcp_oauth` credential with a refresh token is the better pick than a long-lived static token.

**Tom:** This one has no OAuth option, so the token it is. Will it land in our state?

**Priya:** No. The secret arguments on a vault credential, like `token_wo` and `secret_value_wo`, are write-only. Terraform delivers the value to the API, and neither state nor a plan keeps a copy.

**Tom:** Then any variable will do for passing it in?

**Priya:** Declare it as ephemeral. Variables that supply write-only arguments should carry `ephemeral = true`:

```hcl
variable "inventory_mcp_token" {
  type      = string
  ephemeral = true
}
```

Tom sets `token_wo` to `var.inventory_mcp_token`, then opens the agent's configuration and copies the server URL from `mcp_servers` into `mcp_server_url`.